Trimming a summary, rewording it, or dropping the opaque string that came with it all go against one rule of the Claude API: the object must be sent back in future requests exactly as it arrived. An application is free to read the summary, which is human-readable text in the `content` field. The accompanying string is the `signature` field. These two fields, plus `type`, form the `compaction` block that on-demand compaction (beta, header `compact-2026-09-04`) returns.